`search_meetings` and `get_meeting_assets` are two tools on the Zoom MCP server, and each one has its own server-required scope, meaning a permission that the access token must contain. The troubleshooting guide in the partner-built Zoom plugin for Claude lists `meeting:read:search` as the scope for `search_meetings` and `meeting:read:assets` as the scope for `get_meeting_assets`. If either tool fails on scope, the matching value is the one to check on the token.